A self-employed translator keeps winning new customers, and every one of them means typing in their details and then writing up a bill. She wonders whether both chores could be handed off together and how much time that would return.

The Claude case study on Qonto describes a close match. One solo entrepreneur hands two or three new clients a day to Qonto's operator agent, the agent in the Qonto app that runs on Claude and takes on high-frequency admin work. The operator does client creation and invoice drafting in one go, which gives him back half a day of admin every month.

It works by routing each request to a specialized agent scoped to that task. The customer still confirms each invoice before it is sent, since Qonto requires user confirmation for any action with a financial or customer relationship impact.